To keep web requests fast, the developer of a fantasy football league site pushes each Claude login callback onto a background queue that a worker drains later. On busy game days the queue backs up, and some jobs run twice. Both are a poor fit for the authorization code.

In Sign in with Claude (a Beta Service), the `code` that `auth.claude.com` adds to the callback is single-use and expires after 5 minutes. A job that waits longer holds an expired code, and a repeated job holds one that was already spent.

The exchange belongs directly after the callback checks. When `state` and `iss` match, no `error` is present and a `code` exists, the back end sends it straight to the token endpoint, `https://auth.claude.com/v1/oauth/token`, and receives the ID token, the signed JWT that identifies the user.